A browser tab closed while a library catalog team waited for its AWS administrators to fix a policy. The fix has landed, and the developer wonders whether the Amazon S3 bucket must be connected all over again.

It can be retested where it stands. For customer-owned storage in Enterprise Frontier Safeguards (EFS, beta), the **Connect storage** dialog in the Claude Console supplies the setup file and tests the result, and there are two ways to rerun that test after a fix:

* **Dialog still open:** Click **Test again**.
* **Dialog closed:** Go to **Storage destinations**, click **Finish setup**, and then click **Test setup**.

**Finish setup** keeps the AWS account and bucket name entered earlier, which suits this team because neither changed. If the test fails even after the fix, the developer tells the Anthropic account team.